**My understanding is that a separate repository just for intent documents isn't the default and only makes sense in certain cases. Is that what Anthropic says?**

Yes. Anthropic's AI-native SDLC playbook, its blueprint for a software development lifecycle with AI at every stage, suggests a dedicated intent repo under one condition only: when the intent spans many repos. Intent here refers to the plan-stage document, `intent.md`, that Claude drafts. Anthropic's follow-up article of December 17, 2026, "The path to an AI-native SDLC," repeats the playbook's condition when discussing changes that cross several services and teams.